The Safety Cases API lets a program read and respond to an organization's Safety Cases. A Console Admin API key created while that API is available to its Claude Console organization gains this access along with everything else the key can do. There is no way to leave the access out, so limit who can create and hold a key.